`com.anthropic.models.files` is the Anthropic Java SDK package that holds the Claude Files API classes `FileMetadata` and `FileUploadParams`. `DocumentBlockParam`, the class for a document block in a message, lives in a different package, `com.anthropic.models.messages`. These imports accompany `client.files()`, which is used without a beta header in SDK 2.56.0 or later.

```java
import com.anthropic.models.files.FileMetadata;
import com.anthropic.models.files.FileUploadParams;
import com.anthropic.models.messages.DocumentBlockParam;
```